The return value of `client.beta.memory_stores.memories.create` is the new memory object. In a Claude Managed Agents memory store (public beta), a memory is a single text file stored at a `path`, and the object's `id` is the `mem_...` identifier that `memories.update` expects as its first argument. In the Python SDK:

```python
mem = client.beta.memory_stores.memories.create(
    store.id,
    path="/preferences/formatting.md",
    content="Always use tabs, not spaces.",
)
print(mem.id)
```

If `/preferences/formatting.md` already holds a memory, the create fails with `409` (`memory_path_conflict_error`).